**Q: My OAuth client credentials setup on Claude Code's self-hosted Agent Proxy gets refused. I listed the API host in `allowed_hosts`. What's missing?**

Check whether the token URL's host is listed too. For an OAuth 2.0 client credentials credential that uses a secret reference, the stored value is the client secret. The secrets file entry's `allowed_hosts`, the list of hosts the secret may go to, must include both the token URL's host and every host the credential is used for. If either is missing, the proxy refuses the request. The same rule covers any private key, including a JWT bearer key.

```yaml
example-client-secret:
  material: file:/etc/agent-proxy/secrets/example-client-secret
  allowed_hosts: [auth.example.com, api.example.com]
```

Here `auth.example.com` is the token URL's host. Restart the proxy after editing the file.